**Removing srt's Windows profile grant while a volume is unreachable**

Removal of the profile read grant in Anthropic Sandbox Runtime on Windows (alpha) can finish even when a recorded path sits on an unreachable volume and no record exists that could locate it later. The path is dropped from the record, with one caveat: the sandbox group's entry may still be on it should the volume come back. These paths are returned in the `deferred` field of the JSON output:

```
srt-win profile forget --json
```